**I've heard Doctolib is splitting AI review across several specialized agents and not relying on a single reviewer. Is that accurate?**

Yes, as work in progress. Anthropic's Claude Code case study says Doctolib was building a multi-agent risk assessment framework in place of one review agent. In this framework, agents cover privacy, security and other critical dimensions, and the purpose is to decide how much attention each code change needs. Doctolib Staff Engineer Nicolas Klarman explained the reasoning: "This approach allows us to collect concrete evidence of what works in practice, while progressively strengthening the security and reliability of our entire system."